Adding custom auto mode rules in Claude Code while keeping the built-in list has been possible since version 2.1.118. The option covers three settings: `autoMode.allow`, `autoMode.soft_deny`, and `autoMode.environment`. To have custom rules sit beside the built-in ones, where they would otherwise replace them, a user includes the string `"$defaults"` in the setting.